A sports-statistics startup is moving its Claude traffic from the Claude API to Claude Platform on AWS, while a sister team uses Claude Models on Google Cloud (Anthropic managed). Both of its features depend on rulebooks and match data that are uploaded once and reused. The lead engineer starts a table of per-platform differences, expecting to write fallbacks.

For the Files API, the three rows come out identical. On the Claude API, Claude Platform on AWS, and Claude Models on Google Cloud (Anthropic managed), the Messages API is Available on all models, and so is Managed Agents.

The question-answering feature can therefore refer to a rulebook's `file_id` in a `document` block on any of the three. The nightly agent can have match data mounted read-only under `/mnt/session/uploads` on any of the three. Microsoft Foundry (hosted on Anthropic) would be a different row: only the Messages API is listed there.